**When is it safe to switch auto-sync back on after a restore?**

*Argo CD deploys our self-hosted Claude Managed Agents cluster. I'd like to pause it as briefly as possible, maybe only for the rename itself.*

That window is too short. Turn off automated sync before you stop anything for the database swap, because Argo CD, or any tool that manages your deployment the same way, can undo your changes and restart the components you stopped. Keep it off until two conditions are both true: everything is running again, and the tool's source matches what you actually deployed. For a rollback, that means the source has to reflect the old release you deployed before sync resumes. A restarted component matters here, since sessions created after the backup can lose their files if things aren't stopped before the swap.